**I'm wiring up the self-hosted Claude Managed Agents server on Kubernetes and have lost track of the keys. Which Secrets does it want, and is its API key my Claude key?**

They are different keys. The server (access through your Anthropic account team) needs three Secrets in the `cma-server` namespace. `cma-server-db` holds the database password, `cma-server-keys` holds two values you generate, and `cma-server-upstream` holds your Claude API key for model calls. With `PG_PASSWORD` set to the database password and `UPSTREAM_KEY` to your Claude API key, run:

```bash
ENCRYPTION_KEY=$(openssl rand -base64 32)
kubectl -n cma-server create secret generic cma-server-db --from-env-file=/dev/stdin <<EOF
PGPASSWORD=$PG_PASSWORD
EOF
kubectl -n cma-server create secret generic cma-server-keys --from-env-file=/dev/stdin <<EOF
CMA_SERVER__API_KEY=$(openssl rand -hex 32)
CMA_STORE__CREDENTIALS_ENCRYPTION_KEY=$ENCRYPTION_KEY
EOF
kubectl -n cma-server create secret generic cma-server-upstream --from-env-file=/dev/stdin <<EOF
ANTHROPIC_API_KEY=$UPSTREAM_KEY
EOF
```

Keep a copy of the encryption key outside the cluster.